**Q: Big CSV, Claude API. Inline the rows or something smarter?**

For tabular data, consider mounting the CSV into the code execution tool. The model can then query the file in a sandbox, and only the code it runs and that code's output reach the context. The rows themselves stay out of the prompt unless a query returns them.

This is one way of making access to large context efficient, meaning the model gets a narrower path to the data instead of all of it as input tokens. It can add an extra call or more tokens downstream, so compare it against inlining the rows on your own eval before committing to either input shape.